One response from the Claude API's legacy Messages usage report (`GET /v1/organizations/usage_report/messages`) can hold up to 31 daily, 168 hourly or 1440 per-minute time buckets. When no count is requested, it holds up to 7 days, 24 hours or 60 minutes respectively. The number of buckets is controlled by the `limit` query parameter. Whether buckets are daily (`"1d"`), hourly (`"1h"`) or per-minute (`"1m"`) is controlled by `bucket_width`, which falls back to `"1d"` when omitted.

```bash
curl -G https://api.anthropic.com/v1/organizations/usage_report/messages \
    -H 'anthropic-version: 2026-10-21' \
    -H "Authorization: Bearer $ANTHROPIC_API_KEY" \
    -d 'starting_at=2025-08-01T00:00:00Z' \
    -d 'bucket_width=1d' \
    -d 'limit=31'
```